A gym-chain software vendor is choosing a language for a new worker process. The worker will have Claude update class listings on partner websites and, later, operate a desktop check-in program. The architect wants to know which Anthropic SDK carries ready-made support for this and how mature that support is.

Two classes are relevant. The browser toolset class runs the browser use tool, through which Claude works with webpages. The computer toolset class runs the computer use tool, through which Claude gets desktop screenshots and uses the mouse and keyboard. Both classes are available in Anthropic's Python SDK and in its TypeScript SDK, so either language serves both phases of the project.

Each class is in beta, which belongs in the architect's plan. The tool runner that can run the loop is called as `client.beta.messages.tool_runner` in Python and `client.beta.messages.toolRunner` in TypeScript.